Extra tokens and slower responses on Claude Opus 5 can come from a prompt line that tells the model to verify its answer before finishing. That kind of line catches errors reliably on other current Claude models, but Claude Opus 5 already checks its own work well, so the instruction can push it into excess checking. The effect is called over-verification, and the fix is to delete the self-check instruction.